**Why Claude child organizations fall back to invitations**

Child organizations that were provisioned by SCIM directory sync move to invite-only provisioning, with admins inviting users, when the parent organization loses its last connected directory or last connected SSO. Those on just-in-time (JIT) provisioning follow only when the last SSO is the thing removed, an event that also turns off Require SSO across all of the parent's domains. The trigger is turning that connection off, or deleting its identity provider while another one remains. This is part of Claude's multiple identity providers beta for centralized management on Enterprise plans and Claude Platform.